**Q: Someone posted "500 errors" in the incident channel. How should a number like that be reported?**

As a rate against the matching denominator, with the denominator named. The `incident-investigate` checklist in Anthropic's claude-tag-oncall plugin gives this illustration: 500 errors over an hour at 50k rpm (requests per minute) is 0.017%.

The ratio alone isn't enough either. Quote the numerator, the denominator and the ratio together, because the denominator may have moved as well, as when clients give up during an outage and send fewer requests. A ratio whose denominator moved can fall while absolute failures rise.

Every posted number should also carry its unit, since ms and s, bytes and bits, per-second and per-minute, and percent and ratio are easy to confuse.